**Q: For the "before" picture I was going to count failed requests. Is that the right baseline for preserved-thinking work?**

Count conversations instead. One stale `thinking` block fails again on every later request that replays it, so request counts overstate the damage. Before any fix, probe one test slice and record two numbers from that same slice: the share of conversations with at least one prefix break (an edit to the system prompt, tools or earlier messages that invalidates later thinking), and the turn at which each one first breaks. If your current harness already has an eval score, write it down as well, but it's a clean baseline only if those eval runs got no 400s from the Claude API's preserved-thinking check.